**Which Steadybit component fits the request? A decision guide**

The Steadybit plugin in the Claude marketplace comes with two components, get-started and steadybit. Their descriptions in the marketplace listing point to different situations, so a user's request usually indicates which one is relevant.

**The get-started component fits when:**

- The user has just connected Steadybit.
- The user asks to set Steadybit up.
- The user wants to try Steadybit or get started with it.
- The user asks what they can do with Steadybit.

In these cases the component's stated job is to get the user started, and the listing says that it finds out where the user stands.

**The steadybit component fits when the request is to:**

- Explore a system under test, meaning the system that is being examined.
- Assess the reliability of a service.
- Design a chaos experiment and run it.
- Explain an experiment run.

For all four tasks, the listing says that this component uses the Steadybit MCP server. The order of tool calls is one of the topics that it covers.

The dividing line follows from the two descriptions. A newcomer's question such as "What can I do with Steadybit?" matches get-started, while a request such as "Explain this experiment run" matches steadybit. Because the plugin includes both components, it addresses both kinds of request.